# Decision guide: responding to a tool event in Claude Managed Agents

The session event stream of Claude Managed Agents (beta Claude API) reports tool activity with different event types depending on where the tool comes from. Work through these questions for each tool event.

**Question 1: Which kind of tool is it?**

| Tool | Event types |
|---|---|
| Built-in agent tool | `BetaManagedAgentsAgentToolUseEvent`, `BetaManagedAgentsAgentToolResultEvent` |
| Tool from an MCP server | `BetaManagedAgentsAgentMCPToolUseEvent`, `BetaManagedAgentsAgentMCPToolResultEvent` |
| Custom tool | `BetaManagedAgentsAgentCustomToolUseEvent` |

The remaining questions concern custom tool calls.

**Question 2: Has a result that you did not send appeared for this event's id?**
If so, the server closed the call before your answer, which can happen at an interrupt. Such a result shows up on the thread that made the call. Leave the tool unstarted or stop it, and send nothing else for the id. This applies whether or not the event showed a permission.

**Question 3: Does the event include `evaluated_permission`?**

*Yes.* Act immediately on its value:

- `allow`: execute the tool, then send `user.custom_tool_result`.
- `ask`: send `user.tool_confirmation`.
- `deny`: leave the tool unexecuted.

Holding off for `session.status_idle` is a mistake in this branch. A session with other work to do stays `running`, which can delay the idle event for this call considerably or indefinitely.

*No.* Wait. The missing field means that no decision is shown, and the server may have refused the call. The only trigger for execution is a `session.status_idle` event whose `stop_reason.event_ids` contains the call's id. If that event is slow or never arrives, the tool stays unexecuted.